**`anthropic.sessions.events.send` and `anthropic.sessions.update`**

`anthropic.sessions.events.send` and `anthropic.sessions.update` are OpenTelemetry spans for Managed Agents session requests. On the Claude API side, `anthropic.sessions.events.send` parents one `anthropic.session.turn` span for each turn that the request's events start. `anthropic.sessions.update` parents one for each turn that resumes because the request raises or removes the session budget. Each of the two API spans also has MCP client spans as children. The Anthropic SDK's span for either request has the API span as its child.